**Where does the "origin" string for my Access Transparency log come from? I planned to copy it off the first line of the checkpoint.**

Build it yourself instead. In the transparency log (beta), a checkpoint is the signed statement of the log's state, and the origin identifies whose log it describes. Open the Organization page in the Claude Console at `platform.claude.com/settings/organization`, copy your organization UUID, and form this string:

```text
axt.anthropic.com/<organization UUID>
```

That value is what makes a checkpoint yours, so it must not come from the API you are checking. This rules out reading the origin from any API response. It also rules out taking the UUID from the Activity Feed's `organization_uuid` field, even though the field holds the same value as the Console.